**Exercises: predict the response to a mid-conversation model change**

In each exercise, a client on the Claude API replays earlier `thinking` blocks (preserved thinking). Answers describe behavior as of 2026-09-03.

**1.** A conversation runs on `claude-fable-5`, then the next request uses `claude-fable-5-1` with identical history. Does the prefix check fail?

*Answer.* No. The prefix check asks whether the conversation before a block is unchanged, and the `model` field sits outside the conversation record. The request returns 200.

**2.** A conversation goes from `claude-fable-5-1` to `claude-opus-5` and back to `claude-fable-5-1`, with the history intact. Which request fails?

*Answer.* None. Downgrades, upgrades and round trips all return HTTP 200.

**3.** If every direction succeeds, what distinguishes exercise 1 from the downgrade in exercise 2?

*Answer.* Whether the earlier reasoning is used. Claude Fable 5.1 reads blocks from Claude Fable 5. Claude Opus 5 cannot read blocks from Claude Fable 5.1, so that request proceeds without them. On the return to Claude Fable 5.1 every block is read again.

**4.** A request moves from `claude-fable-5-1` down to `claude-fable-5` and also rewrites an earlier message. Give the status for each value of `prefix_mismatch_behavior`.

*Answer.* It is 200 under `"error"` and 200 under `"drop_block"`. A downgrade combined with an edit does not fail in either mode.

**5.** Which check runs first on a replayed block, and does each have its own response?

*Answer.* The model check, which asks whether the current model reads blocks from the producing model, comes first. The prefix check follows it, and both share the same response.